A solo founder selling a knitting-pattern explainer is building a cost spreadsheet and a list of who to contact when something needs changing. Claude is Anthropic's model, so she has typed "Anthropic" into every row. Her app uses Claude Models on Google Cloud (Google managed), which changes those answers.

- **Invoices:** Google Cloud bills you. Prices are on its Generative AI pricing page.
- **Rate limits and quotas:** Google Cloud manages them. Its "Quotas for Anthropic Claude models" page explains how to request an increase.
- **Data handling:** Google Cloud governs it.

The spreadsheet also needs a column for endpoint type, because prices depend on it. On Claude 4.5 and later models, multi-region endpoints (`"us"` or `"eu"`) and regional endpoints (such as `"us-east5"`) cost 10 percent more than the global endpoint.